Parsing the body that Anthropic sends, shaping a verdict that can carry a `deny_reason`, and confirming that a request's signature is authentic are tasks for whoever writes a Claude Enterprise organization's prompt-evaluating service. They correspond to the request and verdict schemas and to signature verification. Operational semantics and integration patterns complete the list of subjects. The service being built is the AI security server behind Inference hooks.